# Glossary: the four `thinking.type` values in the Claude API

The `thinking` request parameter controls whether Claude reasons before answering, and `output_config.effort` sets the effort level. Each type value below works only on certain models. A model that rejects one returns a 400 `invalid_request_error`.

**`enabled`**: thinking with a fixed token budget, written `{type: "enabled", budget_tokens: N}`. It is removed on Claude Opus 5.6, Claude Sonnet 5.6, Claude Opus 5.5, Claude Opus 5, Fable 5/5.1/5.2 and Opus 4.8/4.7. Claude Haiku 5.5 refuses it too. Claude Haiku 4.5 still takes `budget_tokens` on every API version.

**`adaptive`**: the replacement for the fixed budget on the Opus, Sonnet and Fable models just listed. On Claude Opus 5 it is also what runs when `thinking` is absent, because thinking is on by default there. Omitting the parameter is not an off switch.

**`disabled`**: an explicit request for no thinking. Opus 4.8 and 4.7 accept it. Claude Opus 5 and Claude Haiku 5.5 accept it at effort `high` or below and fail at `xhigh` or `max`. Claude Opus 5.5, Claude Opus 5.6, Claude Sonnet 5.6, Fable 5/5.1/5.2 and Mythos 5/5.1/5.2 refuse it at any effort. Claude Sonnet 5.5 refuses it and points to `between_tools`.

**`between_tools`**: the off mode that only Claude Sonnet 5.5 has. The model does not think before responding, and the short updates it writes between tool calls arrive as thinking blocks. Effort must be `high` or below, and `display`, `budget_tokens` and `block_binding` cannot accompany it. Any other model answers `"thinking.type.between_tools" is not supported for this model.`

For Claude Opus 5.6 and Claude Sonnet 5.6, three of the four entries fail: `disabled` and `enabled` at every effort level (Amazon Bedrock included), and `between_tools` as well.